Hashing the whole JSON body of each access event seemed the obvious way for a developer at an elevator-maintenance dispatch company to match it against Anthropic's signed record. The record does not commit to the whole body.

In Claude Platform's transparency log, a beta part of Access Transparency (available to eligible customers), each entry is a leaf: a deterministic serialization of the event's documented fields. Verification proves that those leaf fields are, byte for byte, what Anthropic committed to the log.

Leaf versions determine which fields a leaf includes. A served field that no leaf version includes, such as `workspace_uuid`, falls outside the proof. A field that Anthropic adds to events later is covered only once a leaf version includes it.

The developer rebuilds the leaf from the documented leaf fields instead of hashing the full response, and treats the remaining fields as served but unproven.